**Matching Claude Code telemetry to Anthropic admin API account IDs**

Anthropic admin APIs identify accounts with tagged IDs that look like `user_01BWBeN28...`. To find that same format in Claude Code's OpenTelemetry export, read the `user.account_id` attribute. The account's UUID is exported separately, as `user.account_uuid`. Both values depend on the user being authenticated. Despite its name, `OTEL_METRICS_INCLUDE_ACCOUNT_UUID` governs the tagged ID as well as the UUID, and both are exported without extra configuration because its default is true.